**A newly installed tool is missing in an existing Claude Tag thread**

An Owner points a Slack channel at a sandbox setup that installs a database client, then asks Claude to run the client in a conversation that was already open, and the change doesn't show. Nothing has necessarily gone wrong. In Claude Tag, an ongoing thread stays on its original environment. The valid test is a new thread in that channel, where Claude is asked to run the client the environment's setup script installed.